# Structured output hydration and PHP autoloaders in the Anthropic PHP SDK

PHP autoloaders are callbacks that PHP runs when code asks about a class that has not been loaded yet. Asking them about a name such as `string` is wasted work, because built-in types have no class to load. Two December 2026 releases of the Anthropic PHP SDK (`anthropic-sdk-php`) cut back on these lookups.

The first step came in version 1.18.0 (2026-12-07), when the client stopped running autoloaders on built-in type names. That release also brought API additions: a `user_profile_ids` filter for listing workspaces, `plugin_id` in organization skills analytics, the `storage_capacity_reached` error code on workspaces, and typed errors for the eligibility list methods of beta user profiles.

The second step came in version 1.21.0 (2026-12-14) and concerned the structured output helper. Previously, `fromArray()` on a `StructuredOutputModel` looked up the class of every property that had a value, so the autoloaders were asked for names like `string`. From 1.21.0 the lookup happened only for a property whose value was an array.

That change had a visible side effect. When a `#[Constrained]` attribute had invalid arguments and sat on a property holding a non-array value, `fromArray()` stopped throwing. The mistake was still caught elsewhere: building the schema from the class continued to throw.

Between those two releases, version 1.20.0 (2026-12-10) touched the client in a different way by adding `withMiddleware()` to `RequestOptions`. On the API side, the same version added `delivery_health.traces` to beta telemetry destinations.